**Q: On our Enterprise plan, the Default row in my Claude Code `/model` picker shows a model I chose earlier. Why would Default follow my own pick?**

On Enterprise, saving a default with `/model` while logged in with your claude.ai account records that model on the account (Claude Code v2.1.280 or later). If your admin hasn't set an organization default model, the Default option can resolve to that recorded model, and when it does, the Default row displays its name.

There is a limit. Still assuming no organization default, if model restrictions exclude the recorded model, or it isn't available to your account, Default resolves as though nothing had been recorded.